**`chats_count` in the new projects experience**

`chats_count` measures something other than chats when a Compliance API project belongs to claude.ai's new projects experience, where a project is one ongoing conversation that Claude coordinates. Such a project holds remote sessions, in which Claude runs the work, instead of chats. For these Claude Enterprise projects, marked by `is_coordinated` set to `true`, `chats_count` counts the sessions, up to 5,000.